The webinar "Inside the Cyber Verification Program: Tiers, Migration, and Best Practices," scheduled for October 14, 2026, had an agenda built around Anthropic's Cyber Verification Program (CVP) for verified security teams. Attendees were to learn how to get verified for the access type best suited to their security work. Other items were the use cases included through the CVP on Claude Mythos 5.1 and Claude Opus 5.5, how admins can apply access, and recommended practices from Anthropic's Applied AI team.